When a Bash command names a path that falls under a Read or Edit deny rule, Claude Code 2.1.327 refuses it in more cases where earlier versions would have asked. In bypass and auto permission modes, more Bash commands also prompt the user, and auto mode denies some outright. All of these changes belong to one setting:

```
permissions.blockReadsOutsideWorkingDirectories
```